**`That session's file is missing or didn't pass a safety check.`**

`That session's file is missing or didn't pass a safety check.` is an error that Claude Desktop can show in an SSH remote session when a saved session chosen with `/resume` fails to resume. Two checks on the remote host address it. First, confirm that the session's file exists under `~/.claude/projects`. Second, check that file's owner and mode.